**An `errored` batch result after billing a customer**

If one of your batched Claude API requests returns an `errored` result that contains `invalid_request_error`, check who the request bills. Under Claude Platform linked billing (beta), a request inside a batch fails this way when it bills a linked customer, and the failure shows up in the batch result. Resubmit it with your own organization paying, because billing a linked customer isn't supported in Message Batches.